# Engineering ticket: automate EFS onboarding with the Claude API

**Goal.** Build an internal service that onboards our customers to Enterprise Frontier Safeguards (EFS) through the standard flow, in which we check eligibility and mark each customer's user profile for Anthropic's approval.

**Dependencies**

| Item | Requirement |
| --- | --- |
| Organization | Set up to offer EFS |
| Eligibility list | Anthropic's newest version |
| Matching script | Script plus instructions, supplied by the Anthropic account team |
| Credential for onboarding calls | Developer role or higher, from the organization that carries our customers' traffic |

**Matching component.** It runs on our systems. We may use Anthropic's script or reimplement the rules in its instructions with our own tools. Either way, the check sends Anthropic no customer list and no customer names.

**Profile component.** If a customer has no user profile, create one, then mark it as eligible. The marking request is identical to the one for zero data retention (ZDR). Creating and marking in one request is also supported, which suits new customers.

**Why the Console alone isn't enough.** Some of our customers buy API access from us. Their user profiles have to be created with the API, because the Claude Console has no way to set `access_type`. SDK spellings differ: `accessType` in Java and PHP, `AccessType` in C# and Go.

**Handoff after approval.** For customers who hold their own key and bucket, open a follow-up task to set up that bucket and key once the approval step is done.

**Acceptance criteria**

- Matching runs locally.
- Customers who buy API access get profiles created through the API.
- Bucket and key setup is ordered after the approval step.